**Worked Example: A Late-Night Study Session on StudyFetch**

StudyFetch is a learning platform built on Claude. Its CEO and co-founder, Esan Durrani, describes the problem it addresses as one of competing commitments: in college, students begin exploring internships and jobs, and help is often missing when they need it. "When it's 3:00 in the morning your professor isn't going to respond, you need help," he said in Anthropic's case study on the company.

Consider a hypothetical student with an internship who can only study at that hour.

1. **Asking a question.** She types a question about a confusing lecture in ordinary language. Spark.E, StudyFetch's Claude-powered AI tutor, is available 24/7 in over 20 languages, can analyze lectures and generate study materials, and tailors its explanation to her learning style.
2. **Practicing.** The platform creates practice questions with detailed explanations.
3. **Checking answers.** As she responds, she receives real-time feedback.
4. **Retaining the material.** StudyFetch generates spaced-repetition flashcards, meaning cards reviewed at intervals over time, to support retention.

The session is a sequence of study activities, which reflects Durrani's stated design aim. He said the company is not just building "a generator that solves one problem in three seconds" but a platform where students spend hours learning and understanding the material.

Some real students kept returning for a long time. The case study reports study streaks of over 240 days and attributes that engagement to StudyFetch's implementation of spaced repetition and interactive learning. Durrani said, "Our goal isn't just engagement, it's actual learning."